Friction breakdowns by device, browser, geography or user property are among the things Claude can compute on demand, together with counts, rates, trends, funnels, journeys and dashboards. Users describe the segments, metrics and funnels they want in their own words, and Claude ties those questions to the product by discovering its pages, elements and events. These abilities come from the Fullstory connector listed on the Claude marketplace.